**How the tlsTerminate test fixture CA was generated**

The tlsTerminate test fixture CA, a test-only self-signed certificate authority in the anthropics/sandbox-runtime repository, was produced by one openssl command that writes `ca.key` and `ca.crt`. Its `-subj` value marks the certificate "DO NOT TRUST", and three `-addext` options follow:

```sh
openssl req -x509 -newkey rsa:2048 -nodes -sha256 \
  -keyout ca.key -out ca.crt -days 36500 \
  -subj '/CN=srt-test-ca DO NOT TRUST/O=sandbox-runtime test fixture' \
  -addext 'basicConstraints=critical,CA:TRUE' \
  -addext 'keyUsage=critical,keyCertSign,cRLSign' \
  -addext 'subjectKeyIdentifier=hash'
```

According to the fixture's README, the same command is the way to regenerate the files if they are ever lost or need rotating.